`transcripts[].user_profile_id` and `status.reason` behave differently in Anthropic's Safety Cases API (beta, part of the Compliance API) than in Safety Case files, which Anthropic can write to a bucket in your cloud account. The API sets `user_profile_id` to `null` when there is none or when the flagged message is more than 28 days old, whereas a file leaves the key out when there is none. For closed cases, the API always supplies `status.reason`, but in a file that field can be `null`.